A finance director has half an hour with the company's attorney before answering an auditor about a policy fix. She wants to know which risks to raise and which questions to put.

The attorney brief in the gap-surfacer skill, part of the regulatory-legal plugin in Anthropic's claude-for-legal repository, lists both. The brief is offered to non-lawyers who have not yet had an attorney review a compliance certification or the closing of a gap, meaning a tracked shortfall between policy and regulation.

It names three things that could go wrong: an overbroad certification, an unresolved residual obligation, and an inconsistent prior position.

It also suggests three questions. Is the gap truly closed? Should the company risk-accept it with a rationale instead, which means recording a decision not to fix it? Is outside-counsel concurrence needed? These points matter because a certification later shown to be wrong can be used against the company.